**Picking a backup model for Claude Sonnet 5.5 and 5.6**

*First time setting up refusal handling! We have one service on each Sonnet version, and I'd love one backup that works for both. Possible?*

`claude-sonnet-5` does the job, because it is the only model permitted for both. Claude Sonnet 5.6 may fall back to `claude-sonnet-5-5` or `claude-sonnet-5`, while Claude Sonnet 5.5 may fall back to `claude-sonnet-5` alone. No Opus or Fable model is permitted for either version.

"Permitted" here means allowed as an entry in a request's `fallbacks` list, or as the target of a retry that redeems fallback credit. A retry that you send yourself with no credit token isn't bound by these sets and can go to any model.